**Keeping SSH host limits consistent in Claude Desktop**

An administrator who wants Claude Desktop users limited to approved SSH hosts can't count on two different lists both being enforced. Right after the app starts, it hasn't yet fetched the organization's server-managed settings. A user signed in with a personal account or to a different organization never receives them. With managed sources set to merge, a host found in only one list can be allowed. The remedy is duplication: put the same `sshHostAllowlist` value in server-managed settings and in the managed settings on each computer (Claude Code's MDM policy or managed settings file).